**How can I tell from the audit feed when Cowork got switched on or off for our organization?**

Query the Claude Compliance API activity feed with `GET /v1/compliance/activities` and look for two activity types. `org_cowork_enabled` (the `OrgCoworkEnabled` object) is written when Cowork is enabled for an organization, and `org_cowork_disabled` (the `OrgCoworkDisabled` object) is written when it is disabled. You can narrow the feed to just those two:

```
GET /v1/compliance/activities?activity_types[]=org_cowork_enabled&activity_types[]=org_cowork_disabled
```

Each of these records may carry `previous_value` and `current_value`. Both fields are optional and hold a boolean or null, so parsing code should cope with them being missing or null. The optional `created_at` field is also part of each record.